**Glossary: the measurement terms of eval hill-climbing**

These terms apply when a Claude-powered app is improved round by round against a fixed eval.

**Rep.** One run of one eval case. Each round runs every case at the chosen rep count.

**Noise floor.** The measured size of score movement that cannot be told apart from chance. A change with a smaller effect is kept or reverted largely by luck. Running more reps or adding more cases is what lowers the floor.

**Visible change.** A change whose effect is big enough for the eval to detect. Rounds are reserved for visible changes, and it makes no difference whether an analyzer subagent (a fresh subagent that reads train-split transcripts and proposes a fix) suggested the change or it was written directly. One exception exists: a fix that the user asked for by name still gets its round, and the round's status message says so if the result is expected to land inside the noise floor.

**Ceiling of a fix.** The most that a fix can gain, which equals the score now lost by the cases showing the targeted behavior. To expose this limit, the analyzer states how many cases show the behavior and how much of the target metric it costs across them. If a complete fix would still fall inside the noise floor, the analyzer reports that and proposes nothing.

**Stall.** The state in which no single failure behavior loses enough score to clear the noise floor. The response is to categorize the failures immediately and to offer the user more reps or cases in that round's status message. Inflating the change is not a remedy.